"When you're scaling as fast as we are, having that kind of capability across every team is a force multiplier," one startup CEO said about internal use of Claude. At his company, engineers changed how they work through Claude Code, and Cowork extended that to other staff. Sales and marketing adopted Claude for jobs ranging from tracking a fast-growing customer base to understanding product issues. The CEO is Doug Tallmadge, and the company is Gradial.